**Does the Cerebrium Skills plugin help with config and scaling, or just deployment?**

It covers configuration and scaling too. The Claude marketplace listing for Cerebrium Skills says the plugin comes "with verified cerebrium.toml, hardware and autoscaling guidance." That phrase names three subjects: the `cerebrium.toml` file, hardware and autoscaling. The word "verified" is the listing's own description of the guidance. The plugin's skill, named `cerebrium`, overlaps with two of these subjects, since its description includes writing or fixing `cerebrium.toml` and choosing hardware and regions. The guidance accompanies the plugin's main stated purpose of deploying and operating real-time AI workloads on serverless GPU and CPU.